How many layouts does a PDF exporter for staff Claude conversations need? A developer at an engineering consultancy has planned separate templates for built-in tools, third-party connectors and server-run tools. Three are enough for the Compliance API's local session messages endpoint, which returns Claude Enterprise transcripts of sessions on users' machines using `text`, `tool_use` and `tool_result` blocks.

MCP (connector) calls and results, along with most server tool calls and results, are normalized into the two tool shapes. Any other block type turns into a `[<block type> content not shown]` placeholder. A result looks like this:

```json
{
  "type": "tool_result",
  "tool_use_id": "toolu_01AbCdEfGhIjKlMnOpQrSt",
  "name": "Read",
  "is_error": false,
  "content": [
    { "type": "text", "text": "def test_login_expiry():\n    ..." }
  ],
  "truncated": false
}
```

Its `content` is an array of `text` entries, so the template loops over it.